Her new project crosses from gene data into protein structure and small molecules, and an immunologist realizes she would have to learn the search interface of a dozen unfamiliar databases before starting.

Claude Science from Anthropic is set up for this kind of breadth. Its life sciences plugin includes analysis skills and tools for genomics, single-cell, proteomics, structural biology, cheminformatics and more. Claude Science reads literature and can query 60+ scientific databases, so she can pull what she needs without learning each one. It can also connect to domain-specific open models, meaning openly available models built for a particular scientific field. The immunologist can therefore work across the gene, protein and chemistry sides of her project in Claude Science.